The migration ticket for a catering-quote agent reads "same price, same tier, low risk." The agent runs on Claude Fable 5, and a senior developer wants to know what to search the codebase for before approving Claude Fable 5.1.

Three breaking API changes separate Claude Fable 5.1 from Claude Fable 5 and Claude Mythos 5:

1. Forced tool use fails. Any request with `tool_choice` of `any` or `tool` returns a 400.
2. Thinking blocks are bound to the model that produced them. Only Claude Mythos 5.1, Claude Fable 5.2 and Claude Mythos 5.2 can also read them, and other models drop them.
3. Editing earlier turns invalidates thinking blocks, a behavior called "preserved thinking". Edited history might or might not get a 400.

She searches for forced calls to the pricing tool, fallback routing to other models, and the code that rewrites old menu selections.